**Where computer use worked at its Team and Enterprise announcement**

Computer use, the feature through which Claude takes screenshots and works in approved apps, had a limited scope when Anthropic announced its beta for Team and Enterprise plans on November 20, 2026. It worked in the new Claude experience, where "Chat and Cowork unified" is turned on. At that date it did not work in Claude Code or in tasks started with the separate "Cowork" option. An update dated December 10 later added Claude Code.